**Q: Are there organization settings that rule out the Claude Ship agents?**

Yes, in two groups. The Claude Ship agents aren't available to organizations with zero data retention, the HIPAA configuration, or customer-managed encryption keys. A narrower restriction covers one agent: organizations with FERPA or Access Transparency settings can't start Claude Approvals, the agent that applies a team's written approval policy to pull requests. Anthropic stated these restrictions when it announced Claude Ship in beta on November 23, 2026, for GitHub repositories on Team and Enterprise plans, with PR Steward and Claude Approvals as the two new agents in public beta.